After her laptop shut down abruptly, a graduate student opens Claude Code and sees an unfamiliar line about her configuration and a backup. She wonders whether she must rebuild her setup by hand.

Claude Code can fall back on a backup of its configuration, and it reports this in one of two ways:

```
Restored <path> from <backup>
Claude Code couldn't restore <path>, so this run uses a backup
```

In the real messages, `<path>` is the file concerned and `<backup>` is the backup it came from. The first message means the restore happened. The second means it did not: Claude Code is using a backup for this run, and the file at `<path>` still deserves her attention. The variable related to this behavior is `CLAUDE_CODE_RESTORE_CONFIG_FROM_BACKUP`. She should read which message she got before changing anything.